**I vaguely remember Anthropic's Claude insurance bot having a rule about competitors. Was that the only one?**

It is the last of five. The Python `ADDITIONAL_GUARDRAILS` string in Anthropic's customer support agent guide is a numbered list of behavior rules for the Acme Insurance assistant:

```python
ADDITIONAL_GUARDRAILS = """Please adhere to the following guardrails:
1. Only provide information about insurance types listed in our offerings.
2. If asked about an insurance type we don't offer, politely state
that we don't provide that service.
3. Do not speculate about future product offerings or company plans.
4. Don't make promises or enter into agreements it's not authorized to make.
You only provide information and guidance.
5. Do not mention any competitor's products or services.
"""
```

Rules 1 and 2 keep the conversation within the listed products. Rule 3 bars guesses about the company's future. Rule 4 limits the assistant to information and guidance, with no unauthorized commitments.